Several teachers at a training college have emailed the systems administrator, saying they want to ask Claude for lesson decks and page mockups and need those features switched on for their accounts. The college uses Claude Desktop on third-party (3P), and the administrator has access to its organization settings.

Design and Slides, the features for making designs and slide decks with Claude, are generally available there, but an admin turns them on for the organization's users. In the Enterprise Admin Console, the administrator goes to Organization settings > Desktop 3P > Capabilities. There he turns on Artifacts first, then Design, Slides, or both. If the teachers only wanted presentations, he could turn on Artifacts and Slides and leave Design off; since they asked for decks and mockups, he turns on all three.